On Friday afternoon a teammate asks Lena to review a change that touches a reporting module she has never opened. She scrolls through the added and removed lines in her browser and struggles to follow how the pieces relate.

Claude Code helps with reviewing other people's work as well as with writing her own. Lena copies the URL of the pull request, pastes it into the Claude Code prompt, and asks Claude to walk her through the diff, meaning the set of changes that the pull request proposes:

```
<pull request URL> walk me through the diff
```

Those two things, the pasted link and the request for a walkthrough, are how the review starts. She follows Claude's explanation and then writes her review comments.